Timing logs persuaded the developer of a garden-planning assistant to reject one speed-up and accept another. Neither change has run against the project's eval yet, so nobody knows what either does to the planting advice that the Claude API returns. Both diffs need a label before the weekly review.

The tagging rule of a measured latency search, which weighs many changes against each other on an eval, covers this case. A change whose status in the options table is kept, dropped or can't tell, but which has not yet met the eval, carries the tag *quality not checked*. That applies to the accepted change and the rejected one alike. *Proposed* would be wrong here, since that tag is for changes with status "not tried". Once either change meets the eval, its tag becomes *measured*.